**`0x01` and `0x02` entries for the same event**

`0x01` and `0x02` entries share identical canonical JSON when an Access Transparency event has no optional field. Only the first byte differs, and that is enough to change the leaf hash in the beta transparency log (Claude Compliance API):

```text
SHA-256(0x00 || 0x01 || json)
SHA-256(0x00 || 0x02 || json)
```

An event that the Activity Feed serves with a string `user_profile_id` is a different case. Version `0x01` lacks that field, so a verifier rebuilds the `0x02` entry and no other.